**CMEK organizations and the February 1, 2027 default**

*We use customer-managed encryption keys. My understanding is that unified Claude stays off for us forever unless we opt in. Correct?*

Only until February 1, 2027. With customer-managed encryption keys (CMEK), the unified Claude experience (chat and Claude Cowork in one conversation) is off until an Owner or Primary Owner turns it on. On February 1, 2027, it turns on by default. To prevent that, an Owner or Primary Owner has to select **Keep disabled** in **Organization settings > Capabilities** before that date. Two exceptions exist: the date doesn't apply to organizations that also use a HIPAA-ready configuration or zero data retention (ZDR). ZDR organizations can't have the unified experience enabled at all.